**Test plan: five cases for a cache diagnostics client on the Claude API**

Cache diagnostics is a Messages API feature that stores a fingerprint of a request, which a later turn refers to through `previous_message_id`. These cases check a client against the behavior that three September 2026 releases established.

| # | Request | Expected result |
|---|---|---|
| 1 | `diagnostics` object, no beta header | The request is opted in |
| 2 | `diagnostics` object plus the `cache-diagnosis-2026-04-07` header | Works as before |
| 3 | No `diagnostics` object, no header | The response contains `diagnostics`, set to `null` |
| 4 | Header only | Accepted, `diagnostics` is `null`, no fingerprint is stored |
| 5 | `previous_message_id` points at the case 4 request | Reports `previous_message_not_found` |

**Cases 1 and 2.** The feature left beta on the Claude API on September 23, 2026. The object became the opt-in, and the header became unnecessary but harmless.

**Cases 3 and 4.** The response field used to be omitted when a request carried no `diagnostics` object. On September 18, 2026, it became always present for requests that sent the header, and on September 23 for every `POST /v1/messages` response. Assert on the `null` value, and retire fixtures in which the key is missing.

**Case 5.** On September 9, 2026, the API stopped storing fingerprints for requests without the object. Case 4 succeeds, so the mistake surfaces only one turn later.

Add one multi-turn test as well. It should assert that every turn carries `diagnostics` and that the opening turn contains this:

```json
"diagnostics": {"previous_message_id": null}
```